**What the recorded run leaves untested**

No results exist in the 2026-10-08 records for `single_loop/` or for most of the audit's worklist, because only the returns fold was applied and measured that day. Calling a subagent as a tool was tested separately afterwards, with its records kept in the `as-tool/` folder. This one-change limit belongs to the support-desk example run stored in `examples/support-desk/example-run/` of the single-agent-loop-kit, `anthropics/single-agent-loop-kit`.